**Q: Commands to add someone, remove someone, and see who has access in the Claude Code iMessage plugin?**

All three use the `/imessage:access` skill command. The `allow` form adds a handle (a phone number or Apple ID email) to the allowlist, and it is the primary entry point under the default `allowlist` policy. The `remove` form takes a handle off the list.

```
/imessage:access allow +15551234567
/imessage:access remove +15551234567
/imessage:access
```

Run with no arguments, as in the last line, the command prints the current state: the policy, the allowlist, any pending pairings and the enabled groups.